Before recommending a migration method to his department, a staff engineer wants to see how much real evidence stands behind it and what actual results look like.

The README of the single agent loop kit (GitHub repository anthropics/single-agent-loop-kit) reports two runs of its support-desk example on a real model, done by one person on one model. The first covered the audit, a twelve-task baseline and the returns fold, where folding means turning a subagent into a skill and tools in the main agent. The second covered a seventeen-task baseline and the `diagnostics` subagent called as a tool. Both are recorded as they came out in `examples/support-desk/example-run/`. Each write-up says what was removed from it after the run and what its run did not show, so he can read those limits beside the numbers.